**Getting a session ID before the run finishes**

An application using the Claude Agent SDK does not have to wait for the result message to learn which session a `query()` call is running in. The ID, which is needed to resume or fork the conversation later, shows up earlier in the message stream. Python code has to look one level down, inside the message's `data`, whereas TypeScript code reads a field directly on the message. The message in question is the init `SystemMessage`.